Every request from a freight brokerage's dispatch assistant carries a bundle of carrier-portal tokens pulled from a small encrypted service that one engineer maintains. When a load gets booked wrongly, nobody can say quickly which dispatcher the agent was working for.

Vaults and credentials, the authentication primitives of Claude Managed Agents (in beta), address all three pain points. A credential holds the authentication details for a third-party service, and a vault collects the credentials of one end user. The brokerage registers each dispatcher's credentials once, then references them by ID at session creation.

With that in place, the engineer's secret store no longer needs to run, tokens stop travelling with every call, and the team keeps track of which dispatcher an agent acted on behalf of. Access is workspace-scoped: any API key with workspace access can reference these vaults when creating a session.